When you want the Anthropic PHP SDK to trace Claude API calls without handing a tracer provider to the client constructor, register the OpenTelemetry provider globally first. The method that does this is `buildAndRegisterGlobal()`, called at the end of a builder obtained from `OpenTelemetry\SDK\Sdk`, after your existing `$tracerProvider` and a propagator have been set on it.

```php
use Anthropic\Client;
use OpenTelemetry\API\Trace\Propagation\TraceContextPropagator;
use OpenTelemetry\SDK\Sdk;

Sdk::builder()
    ->setTracerProvider($tracerProvider)
    ->setPropagator(TraceContextPropagator::getInstance())
    ->buildAndRegisterGlobal();

$client = new Client();
```